`query_too_long` and `request_too_large` both concern size, but they describe different parts of a call to the Claude API's web search tool. The first applies to the query, which went over the maximum length. The second applies to the search request as a whole, and a long domain filter list (the tool's `allowed_domains` or `blocked_domains`) is its typical cause. Either code arrives as the `error_code` of a `web_search_tool_result_error` object in a response with HTTP status 200.